Rafael, a data analyst, spends his afternoons approving harmless shell commands from his agent, such as listing a folder. Approving everything blindly feels too loose, since some commands could destroy work.

The `auto` permission policy in Managed Agents fits between those extremes. The server judges each tool call individually from the tool, its input and the session content so far. Calls judged safe are allowed, and calls judged high-risk are denied.

```json
{
  "type": "agent_toolset_20260401",
  "configs": [
    {"name": "bash", "permission_policy": {"type": "auto"}}
  ]
}
```

Some calls will still reach Rafael: one that the server cannot judge evaluates to ask. For some causes it evaluates to deny instead, for example when the organization is out of credits or has reached a spend limit.

The entry belongs in `tools` on the Claude API's beta `POST /v1/agents` endpoint, with `managed-agents-2026-04-01` in the `anthropic-beta` header.